Display options for thinking in the Claude API come with beta headers and have their own streaming behavior. They are described at `https://platform.claude.com/docs/en/build-with-claude/thinking.md`. Two related topics share that page: which Claude models write progress updates, and how thinking relates to effort, the parameter whose levels trade cost against quality. A developer choosing a display option should note its header and how it streams.